`enabledPlugins` acts as organization-wide policy when it appears in Claude Code managed settings. A plugin set to `false` there is blocked from installation at every scope and hidden from the marketplace. A plugin enabled there stays on, because managed settings override local settings. This managed configuration keeps one plugin on and blocks another:

```json
{
  "enabledPlugins": {
    "code-formatter@team-tools": true,
    "experimental-features@personal": false
  }
}
```